# Questions and answers on shaping a Claude Agent SDK session

**Where do the agent's instructions go?**
They go in `systemPrompt` when you build the TypeScript `Options` object, and in `system_prompt` when you build the Python `ClaudeAgentOptions`.

**Which option sets how much work Claude puts into its responses?**
The `effort` option sets the effort level, and both languages use that name. A TypeScript session started with streaming input also has `applyFlagSettings()`, which applies settings at runtime and takes settings file keys rather than options fields, as in `await session.applyFlagSettings({ effortLevel: "high" })`.

**What determines how far the agent can go before it needs approval?**
The permission mode does, set with `permissionMode` in TypeScript or `permission_mode` in Python. With streaming input it can be switched mid-session. In Python the setter is a method of `ClaudeSDKClient`, because `query()` returns a plain iterator without control methods:

```python
from claude_agent_sdk import ClaudeAgentOptions, ClaudeSDKClient

async def main():
    options = ClaudeAgentOptions(model="claude-sonnet-5")
    async with ClaudeSDKClient(options=options) as client:
        await client.set_permission_mode("acceptEdits")
```

**My application serves several tenants. How do I keep their settings and memory apart?**
Multi-tenant isolation combines `settingSources` / `setting_sources`, `env` and `cwd`. The first selects the settings files and CLAUDE.md files that load, the second sets environment variables for the Claude Code process, and the third picks the directory where the session runs. Python merges `env` values over the inherited environment, while TypeScript replaces the subprocess environment with them.